A helper method that returns `MessageCreateParams` is of no use when filling a Claude message batch from Java, because `BatchCreateParams.Request.Builder.params(...)` won't take that type. Converting the helper is mostly a matter of changing where the chain starts: the `.model()`, `.maxTokens()`, `.addUserMessage()` and `.addTool()` calls exist under the same names on the batch-specific builder. For Message Batches API requests in the Anthropic Java SDK, that starting point is `BatchCreateParams.Request.Params.builder()`.

```java
BatchCreateParams.Request.builder()
    .customId("invoice-7")
    .params(BatchCreateParams.Request.Params.builder()
        .model("claude-opus-5-6")
        .maxTokens(16000L)
        .addUserMessage("List the line items in this invoice")
        .build())
    .build();
```